**Minimum content length for Claude prompt caching**

The minimum content length is the amount of content a Claude API request needs before prompt caching will store its processing work. The figure depends on the model. For Claude Haiku 4.5, content must be at least 4,096 tokens long to be cached. The count is the sum of all the messages and blocks being cached, and individual blocks do not each need to reach it. A message like "Hi there!" is far too short on its own.